**`systemPrompt` with append**

"`systemPrompt` with append" in the Claude Agent SDK means selecting the `claude_code` preset, the Claude Code CLI's system prompt, and supplying extra instructions in the `append` field. This method allows additions only, and the preset's tool guidance and built-in safety stay in place. The TypeScript and Python forms are:

```typescript
systemPrompt: { type: "preset", preset: "claude_code", append: "..." }
```

```python
system_prompt={"type": "preset", "preset": "claude_code", "append": "..."}
```